The Melon plugin, a music charts and recommendations plugin in the Claude marketplace, has a language limit stated on its listing: "The service is currently available in Korean only." The same listing announces an English version as planned rather than released. It says that version is scheduled to be made available "within this year", and gives October as the anticipated release month.